Kwame writes help text for a community makerspace and needs to describe, top to bottom, the panel beside an interactive artwork.

For artifacts made under the algorithmic-art skill in anthropics/skills, the sidebar has four sections in this order:

1. **Seed** (fixed): the seed display and Prev/Next/Random/Jump buttons. The seed is the number that selects one reproducible variation.
2. **Parameters** (variable): controls created for the particular artwork.
3. **Colors** (optional and variable): included if the art needs adjustable colors.
4. **Actions** (fixed): Regenerate, Reset and Download PNG buttons.

Fixed sections are always included exactly as shown, so Kwame can write those parts once. Colors may be absent from some pieces. The skill further requires Claude to make the seed controls work (prev, next, random, jump and display), along with the Regenerate, Reset and Download buttons.